`limit` is an optional numeric query parameter of the Claude API's List Workspace Members endpoint that sets the number of items returned per page. When it is left out, the value is `20`. The minimum is `1` and the maximum is `1000`. This request asks for pages of 100 items:

```
GET /v1/organizations/workspaces/{workspace_id}/members?limit=100
```